# Questions and answers: the front door of mcp-server-dev

**What is `mcp-server-dev`, and where is it kept?**
It is a plugin whose skills help design and build MCP servers meant to work seamlessly with Claude. Its files sit in the `plugins` folder of `anthropics/claude-plugins-official`, Anthropic's GitHub repository for its own plugins.

**Which skill runs first?**
The first skill is `build-mcp-server`, which the plugin's README calls both the "entry point" and the "front door."

**How does a user reach that skill?**
A plain request is enough: asking Claude to "help me build an MCP server" triggers it. A user who prefers to name the skill can run this command:

```
/mcp-server-dev:build-mcp-server
```

**What does the skill want to know?**
It asks four questions. The first is what the developer is connecting to, and the second is who will use the server. The third is the size of the action surface. The fourth is whether UI inside the chat is needed. The path it recommends is drawn from those answers.

**What does it decide?**
Having interrogated the use case, `build-mcp-server` picks a deployment model and a tool-design pattern. The deployment model is remote HTTP, local stdio, or MCPB, which means a local stdio server packaged with its runtime.

**Does it do all the building itself?**
It does not in every case. Part of its role is routing, which means passing the work to one of the plugin's specialized skills.